**Decision guide: choosing `load_workbook` options under Anthropic's xlsx skill**

openpyxl opens a spreadsheet with `load_workbook`, and Anthropic's xlsx skill for Claude describes how the arguments change what survives.

**If you need the formulas,** use the default load. It returns formula strings and no values.

**If you need the computed numbers,** pass `data_only=True`. It returns the cached values, and the formulas are gone.

**If you need both,** load the file twice, because a single pass cannot supply formulas and values together:

```python
formulas = load_workbook("model.xlsx")
values = load_workbook("model.xlsx", data_only=True)
```

**If you intend to save,** do not save the `data_only=True` workbook. It has no formulas left in it, so saving replaces every formula with a literal, permanently.

**If openpyxl has just written the file,** run the skill's recalculation script before reading values. Without that step, `data_only=True` returns `None` everywhere.

```bash
python scripts/recalc.py output.xlsx
```

A `None` has a second possible cause: a formula whose result is the empty string `""` also reads back as `None`.

**If the file is an `.xlsm`,** pass `keep_vba=True`. The workbook loses its macros otherwise.

**If some cells contain text that is only partly bold or italic,** load with `rich_text=True`, or that formatting is flattened. With the option on, the `.value` of such a cell is a `CellRichText` rather than a `str`.

```python
macro_book = load_workbook("model.xlsm", keep_vba=True)
styled_book = load_workbook("model.xlsx", rich_text=True)
```